Adding a GitHub repository to a Claude Tag Bundle through the Claude Tag API (beta, Claude Enterprise only) is an update that carries every current entry plus the new one. Here the write access list held `acme-labs/*` and `acme/api`, and the Python SDK call adds `acme/web`. Anything omitted is removed, including a repository that someone added in claude.ai after you read the list.

```python
client = anthropic.Anthropic()

result = client.beta.organization.claude_tag.bundles.repositories.update(
    "capp_011CZkZjLP1cWxj5EtMmdgbq",
    repositories=["acme-labs/*", "acme/api", "acme/web"],
)
```